An astronomy club's site has an agent produce a monthly observing table. The developer currently asks it to print the whole table in its reply, then scrapes the text and repairs the broken columns by hand.

Claude Managed Agents (beta) has a directory meant for deliverables: whatever the agent writes to `/mnt/session/outputs/` is exposed by the Files API. These files are scoped to the session that made them, so they are listed by session ID and downloaded by file ID. With the Python SDK:

```python
files = client.beta.files.list(
    scope_id="sesn_abc123",
    betas=["managed-agents-2026-04-01"],
)
for file in files:
    print(file.id, file.filename)

content = client.files.download(files.data[0].id)
content.write_to_file("output.txt")
```

Filtering by `scope_id` needs the `managed-agents-2026-04-01` header shown. Outputs are listed shortly after the agent finishes writing them, sometimes seconds after the session goes idle. Once a file is in the list, its upload is complete.